**When a member builds a plugin and wants others to have it**

A member of a Claude Team or Enterprise organization who has built a plugin has two routes apart from the marketplaces that owners run. One is sharing it directly with chosen colleagues or groups. The other is submitting it for publication in the organization's library, after which the submission waits for review on the "Requests" tab of Organization settings > Plugins & skills. How sharing and publishing work for users is controlled on that same page, in the "Policy" tab.